**Q: Is there a way to cap how much the MCP Inspector goes through when it verifies skills? I assumed I could set it on any client.**

There are two budget flags for a skills verification run, and they exist in the CLI and TUI only, not in the web client. `--skill-catalog-max-skills <n>` sets the most skills the run covers, and `--skill-catalog-max-bytes <n>` sets the most bytes it reads. If your file has `skillCatalogMaxSkills` or `skillCatalogMaxBytes`, the matching flag overrides that setting.

```bash
mcp-inspector --tui --config ./servers.json \
  --skill-catalog-max-skills 20 --skill-catalog-max-bytes 500000
```

The numbers above are example values, so choose limits that suit your run.